At a marketing agency on Claude Enterprise, an operations developer is building a monthly dashboard that answers one question from leadership: which plugins and skills do staff actually use, and how often? She starts from the Plugins API's list of the organization's plugins and notices that plugins published by Anthropic never appear in it.

Usage reporting belongs to the Analytics APIs. The Plugins API inventories and manages a Claude Enterprise organization's plugins, while the Analytics APIs report which plugins and skills members use and how frequently. The gap she noticed is expected: Anthropic-published plugins are not inventoried by the Plugins API, but the Analytics APIs do report their usage. Her dashboard should take its usage numbers from the Analytics APIs and call `GET /v1/organizations/plugins` only when it needs the inventory.